Before approving a repository migration, Kwame, who leads a newsroom's tools team, asks what reporters will see the next morning: will their style-guide plugin disappear, and which copy of it will run?

In Claude Desktop on 3P, a plugin marketplace is the `marketplace.json` catalog that lists an organization's plugins. If the move follows the procedure, the plugins stay installed on the next sync. That means every device on Claude Desktop 3.6556.1 or later, unchanged marketplace and plugin names, and one configuration change that swaps the old `allowedPluginMarketplaces` entry for a new one with `expectedName` set to the marketplace `name`.

From then on, the plugins run whatever the new source lists under the same names, so Kwame should review the new repository's contents first. The new entry's `installationPreference` setting applies in place of the old one's, so he checks that value before deploying too.